**Does a `tool_use` stop reason guarantee at least one tool call in the content?**

Almost always, but there is a rare exception: a Claude Messages API response can stop with `tool_use` while containing no tool call. A manual loop written with the Claude Go SDK would then finish walking `resp.Content` with nothing collected, and passing that slice to `anthropic.NewUserMessage` would produce an empty user message. Don't send it. After gathering results, check the slice length and leave the loop when it is zero. In this snippet, `toolResults` is the `[]anthropic.ContentBlockParamUnion` that holds the turn's `tool_result` blocks.

```go
if len(toolResults) == 0 {
    break
}
messages = append(messages, anthropic.NewUserMessage(toolResults...))
```